**What if the lead finishes or crashes without killing its helpers? Orphaned tasks?**

The runner cleans them up. In the async subagents example from the Claude Cookbook recipe "Async multi-agent orchestration" (June 2026, Python SDK with asyncio), `run_spawn_lead` puts the lead agent's `run_agent` call in a `try` block. Its `finally` block cancels every helper task still held in the `helpers` dictionary, which maps helper names to their `asyncio.Task` objects:

```python
finally:
    for t in helpers.values():
        t.cancel()
    await asyncio.gather(*helpers.values(), return_exceptions=True)
```

Helpers the lead already dismissed through `kill_subagents` were popped from that dictionary, so this step handles only the ones left over. It runs whether the lead returns an answer or raises an error.